`BetaAbstractBrowserToolset20260801` is the beta base class for writing your own driver for Claude's browser use tool. A driver is the code that actually operates the browser. Python imports the class from `anthropic.tools.browser`, and TypeScript imports it from `@anthropic-ai/sdk/helpers/beta/toolsets`. Your subclass implements browser actions as member methods, such as `navigate`, `screenshot`, and `left_click`, and each one hands the work to your own automation backend, for example a wrapper around Playwright.

```python
from anthropic.tools.browser import BetaAbstractBrowserToolset20260801

class MyBrowser(BetaAbstractBrowserToolset20260801):
    def __init__(self, backend, **options):
        super().__init__(**options)
        self.backend = backend
```